**Q: What do `refuted-` and `unresolved-` mean on Claude Security gate patches?**

They show outcomes of adversarial validation by a clean agent in Stage 1 (Default Attack Surface Reduction) of the Claude Security plugin's attack-surface-analysis skill. Only confirmed candidates enter the report and the counts; refuted and unresolved items are recorded separately. When a gate's zero-behavior-change claim is refuted, the gate is dropped or reworked. Either way its patch file gets a `refuted-` name, and the report names it as not to be applied. A reworked gate is a new patch file, and its claim goes to a fresh clean agent. A gate left unresolved is delivered with an `unresolved-` name and counted nowhere.